Finding a colleague's skill already active without having enabled it is possible in Claude only on Enterprise plans. It happens when the skill was shared directly with you and passed Anthropic's automated checks. The enabled state isn't permanent: a later change to the skill may switch it off, and it then waits for you to review it and re-enable it. You learn about the early activation from a notice, whose options are labeled "Turn off" and "View."